**My shop software has no API and isn't on Zapier. Couldn't Claude just scrape the screens for me? What would it suggest instead?**

The build-connector skill in Anthropic's small-business plugin steers away from that. Its discovery guide holds that an honest no with a workaround is more useful than a fragile screen-scraping build the owner cannot maintain. The guide's sample reply, written for a system with no API and no Zapier listing, offers two workarounds. One is a manual CSV export the owner drops weekly, which everything downstream can work from. The other is a scheduled report that emails a PDF, automatic but messier to parse. The sample recommends the first:

```
The CSV is more reliable. Want to try that?
```